**Platform Zero Data Retention terms**

The Platform Zero Data Retention terms are what a platform that offers Claude to its own customers must accept to use Claude Opus 5.6 under legacy zero data retention (Legacy ZDR). Acceptance comes in addition to an eligibility confirmation from the platform's Anthropic account team. The terms aren't required if terms signed earlier already cover the model. They also aren't needed for non-promptable offerings when the account team confirms that those are the only offerings the platform has.